**Troubleshooting: Claude ignores text sent after tool results**

*Symptom: Claude Sonnet 5.5 or Claude Haiku 5.5 disregards what the user typed during a tool loop.*

Check whether the application wrapped the user's words in a `role: "system"` message. Following tool results, both models can read user words in that position as a prompt injection and skip them. System messages are an option for values supplied by the operator, the developer running the application. Move the user's words into the user message that returns the results, as a text block positioned after the last `tool_result`, and assemble that message fully before sending it. If the turn used programmatic tool calling or has a server tool call still without a result, hold the words for the next user message.

*Symptom: Claude Sonnet 5.5 stops acting on the operator's reminders.*

Look at how often they are sent. The Claude API's turn-scoped reminder looks like this, follows the user message with the tool results, and needs the beta header `mid-conversation-system-clear-at-2026-08-21`:

```json
{
  "role": "system",
  "clear_at": "next_user_message",
  "content": "Run the linter before you report that a task is done."
}
```

A loop that attaches one to every round invites trouble on Claude Sonnet 5.5, which can dismiss operator instructions and reminders as an injection when they trail each tool result. Send them selectively on that model.

*Symptom: the model in use takes no system messages at all.*

Deliver the reminder as a text block in the user message. This case arises after a switch to a model outside the supported list. Where a platform supports mid-conversation system messages, all Claude models with preserved thinking are on that list.